**What does Ai-jen Poo mean by "dignity-driven AI"?**

Poo, co-founder and president of the National Domestic Workers Alliance (NDWA), used the phrase in Anthropic's case study about Ask Aya, NDWA's Claude-based support tool for nannies, house cleaners and home care workers. She described the promise of dignity-driven AI as "technology built with workers, governed by workers, and connected to the trusted support systems that help some of the most vulnerable workers in our economy build dignity, security, and voice." Her description has three parts: workers help build the technology, workers govern it, and it links to support they already trust. In Ask Aya's case, workers chose the name and logo and helped design and vet the product through NDWA's board and councils.